**Fully stopping the Claude Science desktop app on Windows**

Closing the window is not enough to stop the Claude Science desktop app on Windows, which keeps running afterward. A full stop takes the **Quit Claude Science** command, found in the menu of the app's icon in the taskbar's notification area. That same icon brings the window back with a click. These steps concern the standalone app, which has been replaced by Claude Science within Claude. Its access period closed on December 16, 2026, and on January 8, 2027 for Enterprise.